Launch day for a wedding planner's vendor-matching assistant is Friday, and the checklist puts "send safety data to our own bucket" five minutes before doors open. The Amazon S3 bucket has already passed its test in the Claude Console.

That item belongs earlier. Customer-owned storage, part of Enterprise Frontier Safeguards (EFS, in beta), keeps a workspace's Sealed Safety Data in your bucket once the bucket is selected for that workspace, and the change doesn't take effect right away. Make the selection before the workspace carries traffic that needs to be stored in the bucket.

In the Claude Console, open the workspace's **Data retention** page and select the **Enterprise Frontier Safeguards** card. Select the bucket under **Sealed Safety Data storage**, then save the workspace. Confirm first that this is the right Anthropic organization, because selecting the bucket ties it to the organization, and the tie should be treated as permanent.